Cloud cost data from AWS Cost Explorer or GCP Billing is out of reach of the existing tools in the Agent SDK workshop (anthropics/agent-sdk-workshop), and so are pull request diffs from the GitHub API. Writing a `get_cloud_costs` tool closes the first gap and enables the Spend analyzer idea. Writing a `get_pr_diff` tool closes the second and enables the idea named Code reviewer.